Claude Tag is the first to respond to incidents in Slack at the Run level of the Maintain stage in Anthropic's article "The path to an AI-native SDLC". People guide it and authorize its actions. At this level, Claude can open a PR for review or start a pre-approved runbook when a problem is serious. Teams also add an eval, a test case that defines a correct result, for each incident they fix and each type of vulnerability they find.